**Q: Deleting a project file through the Compliance API gave me a 403 with an error code in the body. Time for a new key?**

Check before you create one. When the project is in the new projects experience, both project deletes and file deletes can return a 403 that has nothing to do with scopes: organization settings refused the delete. That response usually carries an error code, which you'll find in `error.details.error_code`.

A scope failure looks different. Its message shows the key's scopes after `Got:` and the scope the delete requires after `Needed:`, and a new key with that scope is the fix. Since the error code is usually rather than always present, read the message as well when the code is absent.